An archivist's developer, Farah, built a gallery of scanned letters for claude.ai. Her search tool returns each scan as base64 along with its full transcription, and with more than a few matches the gallery never appears.

The gallery is an MCP App, an interface displayed for an MCP tool call, and those blobs inflate the tool result. In claude.ai and Claude Desktop, a result exceeding approximately 150,000 characters is written to the sandbox filesystem when Claude's code execution sandbox is active, leaving the app with a file pointer instead of structured content.

The remedy is to defer heavy content. When data includes large blobs such as full document text, base64-encoded images or extensive logs, the initial result should return identifiers or previews. Farah returns an identifier and a short excerpt per letter, and provides a separate tool that retrieves the full scan and text when needed.